An advisor who reads the chat reply first and the saved file later asks whether the two might describe the portfolio differently. The Summary-First Convention in the portfolio-rebalance-review skill, from Anthropic's Claude for Financial Advisors plugin, addresses this. Claude is told to open the chat response with the same Executive Summary that opens the markdown file, using the same sentences and not a paraphrase or a second summary written for chat. It then offers two to four directions to go deeper. The tables stay in the file. The reply ends with a closing pair: the directions to go deeper and the question about exporting to another format. Nothing is placed between those two.